`/legal-response`, a command in Anthropic's Legal Productivity Plugin that drafts replies to legal inquiries from templates, takes an inquiry type as its argument. The common types are:

- `dsr` or `data-subject-request`: data subject access, deletion or correction requests
- `hold` or `discovery-hold`: litigation hold notices
- `vendor` or `vendor-question`: vendor legal questions
- `nda` or `nda-request`: NDA requests from business teams
- `privacy` or `privacy-inquiry`: privacy-related questions
- `subpoena`: subpoena or legal process responses
- `insurance`: insurance claim notifications
- `custom`: a custom template